"Confirm Cleanup + Upgrade Posture" is step 5 of the Rivet SDK runbook in the Zoom plugin of `anthropics/knowledge-work-plugins`. It covers upgrades of `@zoom/rivet` with three instructions. All module constructors and options should be revalidated on each upgrade. Compatibility shims should be kept when module or type names change. The changelog should be reviewed version by version, starting at the current deployment and continuing to the target version.